**Waiting for a human reviewer without an open connection**

A reviewer may take a while to decide on something an agent escalated. If an application streams Claude Managed Agents session events in a single process, an HTTP connection remains open for that whole wait. That is handy in development, yet it fails to scale and is lost when the process restarts. In production, the session can simply sit idle until your server sends its answer. The server finds out that attention is needed by registering a webhook on `session.status_idled`.